**Disabled members of `browser_toolset_20260801` can still be named**

A disabled member of the Claude API's browser use tool is removed from the tool definition that Claude receives. Removal is not a guarantee that a supported model, such as `claude-opus-5-5`, never names that member in a call. The executor, meaning the application code that runs browser calls, must therefore keep a path for this case and answer with an error result. With the entry below, a call to `hold_key` still needs that error reply.

```json
{
  "type": "browser_toolset_20260801",
  "configs": { "hold_key": { "enabled": false } }
}
```